The MCP tunnels page of the Claude Console lives at `platform.claude.com/workspaces/default/resources/mcp-tunnels`. It lists the tunnels that route traffic to MCP servers in a private network, and it is the place where a tunnel gets archived, through the **Archive** item in the tunnel's row menu. Archiving is permanent and immediately stops the tunnel from accepting connections. The feature is in research preview on Claude Platform and is opened by requesting access.